Elena runs developer tooling at a manufacturer. The laptops' MDM policy lets Claude Code use the Anthropic API and Amazon Bedrock. She then added Microsoft Foundry through server-managed settings, yet Foundry sessions were still refused.

This is how `allowedProviders` (managed, Claude Code v2.1.285 or later) combines lists. A list set by the machine's own admin sources, meaning MDM policies and managed settings files, keeps applying when server-managed settings deliver one too. A session may then use only providers on both lists, so the server-managed list can narrow what the machine allows but never widen it.

With `["anthropic", "bedrock"]` on the machine and `["bedrock", "foundry"]` from the server, only `"bedrock"` is usable. To permit Foundry, Elena has to add `"foundry"` to the machine's list as well.

Dropping the machine list has a cost: a list delivered through server-managed settings alone reaches only sessions that fetch server-managed settings.